**Q: Two refactors are planned for our Claude API client: spelling out `effort` in every request, and varying it per message on hard turns. Is either one dangerous for prompt caching?**

The first is safe as long as the value you write is the model's default. Setting `effort` explicitly to the default is the same as omitting it, so the cache survives. A different top-level value between requests should be treated as starting the cache over.

The second is conditional. A per-message effort change keeps the cache only where both the model and the `thinking` setting that your code sends accept it. Any other combination returns a 400 error. Confirm support for your exact model and `thinking` configuration before you ship it.